Rashid administers his company's GitHub repositories. A developer has created a token so that a release pipeline can list their MCP (Model Context Protocol) server, and has saved it as an ordinary repository secret.

That pipeline uses PAT (personal access token) authentication to the MCP Registry, which is currently in preview. For this method, `MCP_GITHUB_TOKEN` should come from a protected GitHub Environment, not a plain repository secret, and the environment should be restricted to the default branch / release tags. Rashid moves the token and names the environment in the GitHub Actions job, which needs only `contents: read`:

```yaml
jobs:
  publish:
    runs-on: ubuntu-latest
    environment: mcp-registry-publish
    permissions:
      contents: read
```

The login step passes the token to `mcp-publisher`:

```yaml
- name: Authenticate to MCP Registry
  run: ./mcp-publisher login github --token ${{ secrets.MCP_GITHUB_TOKEN }}
```

OIDC authentication remains the recommended method.